`client.user_profiles.delete` is the Anthropic Python SDK method for deleting a user profile, the record that Claude Platform holds for one of your end customers. Create the client, pass the stored `uprof_` ID, and read the ID back from the result:

```python
client = anthropic.Anthropic()

deleted = client.user_profiles.delete(profile_id)

print(deleted.id)
```

The response repeats the ID you deleted and carries `"type": "user_profile_deleted"`. The operation is permanent.